**Requesting a later page of agent versions on Amazon Bedrock**

When a Managed Agents (beta) agent on Amazon Bedrock has more versions than fit in one response, the Claude API's List Agent Versions endpoint paginates with cursors. A cursor here is an opaque string that identifies a page of results, and the response field `next_page` carries the one for the next page. Requests send a cursor in the query string of `GET /anthropic/v1/agents/{agent_id}/versions`, under the optional string parameter named `page`.